**What left your process may not be what arrived**

Your code builds a conversation without editing earlier turns, yet the Claude API still returns "The block is bound to a different conversation" or a `prefix_binding_mismatch` entry for `claude-opus-5-5`. Both signal that content ahead of a thinking block changed. Put two request bodies side by side: the one your code produced and the one actually forwarded. This comparison applies whenever the path to the API runs through someone else's library or proxy.